**Worked Example: A Monday Safety Review with Samsara MCP**

Consider a fleet manager who uses Samsara MCP, the Claude marketplace plugin that connects Claude to a Samsara account, and who wants a regular look at safety. The example is illustrative, and each capability in it comes from the plugin's listing.

The manager begins by asking Claude for a weekly safety report. Safety is one of five report areas, the others being compliance, dispatch, maintenance and fuel. Building a weekly report is a multi-step task, and the listing explains how Claude handles such work: it uses Samsara's tools to find the queries available for the manager's account, then runs them against live data.

With the report in hand, the manager picks one figure and asks about it, since the plugin allows follow-up questions on any number. The review can go further into the material the plugin exposes: safety events, scores and trends, hours of service status and logs, and driver vehicle inspection reports, abbreviated DVIRs.

Next, the manager makes the review recur. Scheduling recurring work is a listed capability, and a Monday safety review is one of the listing's two examples; a pre-dispatch check is the other.

Some issues need to be caught earlier than the following Monday, and for those the manager sets up alerts. The listing's examples of alert subjects are hours of service violations, safety events and vehicle faults.